**Resolution of an eval used for hill-climbing**

Resolution is an eval's ability to show a real improvement above its own noise. It matters most when the eval will drive hill-climbing, meaning repeated rounds of changing a Claude app and re-scoring it. Cases and repetitions both feed resolution, so they are budgeted together before the first round. Two routes reach the same place: fifty or more inputs with a random held-out slice, or fewer inputs each run more times. Discovering too little resolution only after several paid rounds is the costly outcome.